The bakeoff and the pilot are the two exercises in Step 2 of the Claude Code Migration Kit, and both test the rulebook of translation decisions. In the bakeoff, two translators work in separate contexts: one follows the rules, and the other never learns that they exist. A diff inspector then turns every difference between their translations into a verdict on a rule. The pilot runs the production pipeline exactly as the later fan-out across parallel agents will run it, and it is graded on obedience to the rules, not on output quality.